**Q: There's a commented-out `workspaceId` line in the example values for the MCP tunnel chart. When do I need it, and is uncommenting it enough?**

You need it when the tunnel is in a workspace other than your organization's default, and it is one of two steps. For the Anthropic Helm chart for MCP tunnels (research preview on Claude Platform) with programmatic access, first add the federation rule's service account to that workspace. The Tunnels API authorizes requests against the service account's workspace memberships, so the membership has to exist. Then set `api.wif.workspaceId` in `values.yaml`:

```yaml
api:
  wif:
    federationRuleId: "fdrl_..."
    organizationId: "00000000-0000-0000-0000-000000000000"
    workspaceId: "wrkspc_..."
```

A tunnel in the default workspace can leave the line commented out.